**`claude -p` for read-only pipeline steps**

`claude -p` runs Claude Code non-interactively with a prompt, and it is the starting point for adopting Claude Code in a CI/CD pipeline. The platform engineer begins with read-only judgment steps, such as triaging a failed build, summarizing a flaky test, or drafting the changelog. This step runs only on failure and appends Claude's analysis to a file:

```yaml
- name: Triage failed build
  if: failure()
  run: >
    claude -p "Read the build log at out/build.log. Identify the most
    likely cause, say whether the failure looks flaky or real, and write a
    three-line summary for the PR thread." >> triage.md
```